**Q: Retried for a while, still 404 on one flagged message. Claude Platform, Safety Cases API. What could make it permanent?**

For a lasting 404 on a message read (a request to read a flagged message), the possible causes on Claude Platform include these four:

- The message has expired, or it isn't flagged anymore.
- It doesn't appear in any of your Safety Cases.
- It was sent with a user profile, and the credential you're using can't read messages of that kind.
- The `anthropic-user-profile-id` header on your request doesn't match the message.

The list isn't exhaustive. If the read keeps failing, investigate the message another way, using its Transcript in a Case bucket if the workspace has one, or your own logs.